CMO Studio, a Claude marketplace plugin for putting apps online, divides responsibility between the AI agent and the person using it. Its listing puts the arrangement this way: "The agent does the work over MCP, you approve the deletes." The agent, which can be Claude Code, Cursor or another AI agent, carries out the tasks over MCP, and deletions are left for the user to approve.